For a sheet-music shop's search box, a developer wrote a Python loop that visits each piece's description, measures both vector lengths, divides by them and tracks the highest score so far.

Most of that work is unnecessary with Voyage AI embeddings, the text vectors from a provider that Claude developers can use because Anthropic has no embedding model. Voyage AI normalizes its vectors to length 1, so cosine similarity and the dot product give the same number. One `np.dot` call scores every description against the query, and `np.argmax` returns the position of the top score, which is the index of the best match.

```python
import voyageai
import numpy as np

vo = voyageai.Client()
documents = ["Slow piano waltz for beginners", "Fast violin caprice"]
query = "easy piano piece"

doc_embds = vo.embed(documents, model="voyage-4", input_type="document").embeddings
query_embd = vo.embed([query], model="voyage-4", input_type="query").embeddings[0]

similarities = np.dot(doc_embds, query_embd)
retrieved_id = np.argmax(similarities)
print(documents[retrieved_id])
```